Creating a key in the AWS Console is the step that marks one exception to the usual Claude API setup. Most developers make a Developer API key, the secret sent with each request, in the Claude Console. The exception belongs to Claude Platform on AWS, which comes with its own keys. A team onboarding to that platform should open the AWS Console when it needs a key, then follow the platform's API key authentication section to send it.